`folder-onboarding` is the getting-started skill in the Folder plugin listed in the Claude Marketplace. Its topics are the folders that the connection reaches, reading versus changing, connecting again, guest folders, the apps, and undo. The skill is meant for the time a person first uses Folder through the plugin, or for when they ask what Folder can reach.